**Q: My draft review mostly says "great job" in different ways. By the standards of Anthropic's `performance-review` skill, that's fine for a strong performer, isn't it?**

A: It isn't. The skill, in the human-resources plugin of anthropics/knowledge-work-plugins, advises being specific and says outright that "Great job" isn't feedback. Its example of real feedback is "You reduced deploy time 40% by implementing the new CI pipeline", which names both what the person did and the result.

An all-praise draft also misses a second tip, which is to balance positive and constructive feedback. The skill says that both are essential and that neither should be a surprise. To follow it, replace the general praise with concrete examples and add constructive points alongside them.